# Comparison: how the Claude Tag gateway sample treats problem tokens

The gateway in `anthropics/claude-tag-wif-gateway-sample` verifies Claude Tag identity tokens against keys from each accepted issuer's JWKS, the key set at the `jwks_uri` named in `<issuer>/.well-known/openid-configuration`. The default list has one issuer, `https://identity.anthropic.com/agents`. The table compares several token problems, the gateway's behavior and the test coverage.

| Problem | Gateway behavior | Covered by tests |
|---|---|---|
| `alg=none` | Rejected, since only ES256 is accepted | Yes |
| Signed with another issuer's key | Rejected, since the `iss` claim chooses the key set | Yes, in `tests/test_issuers.py` |
| Unknown key id | Key cache refreshes once before rejecting | Yes |
| Expired | Rejected with no clock allowance | Yes |

Two rows relate to the Claude Tag documentation in opposite ways. The single refresh on an unknown key id implements the documentation's troubleshooting advice and absorbs key rotation. Expiry handling is tighter than the documentation: tokens live 10 minutes and up to 60 seconds of clock skew is allowed, yet the sample sets `leeway=0` in `gateway/auth.py`. Operators need to keep the gateway's clock synchronized for that reason.

Beyond these rows, the suite in `tests/` verifies rejection of wrong-audience, bad-signature, wrong-issuer and missing-claim tokens, and acceptance of a valid token against a local JWKS. The file `tests/test_issuers.py` covers the accepted issuer list: the default, one explicit issuer, two issuers verified with their own keys, and a token naming an unlisted issuer. All of it runs offline under `pytest` with locally generated throwaway keys and no Anthropic dependency.